Developers who need to check that their agents meet performance benchmarks, or who want practical ways to assess agentic capabilities, will find both subjects in an on-demand session from Anthropic and Mesh-AI. That same session teaches the technical basics of developing agents by way of hands-on demos and explains how Claude Agents can be put to use in production. Its title is "Building with Claude in Europe: Agent Fundamentals."